A low hit rate in Claude prompt caching isn't always the prompt's fault. Before rewriting anything, check whether the same prompt is being sent from more than one workspace, since each workspace then writes its own entry and reads only that one. This per-workspace cache isolation applies on Microsoft Foundry, Claude Platform on AWS and the Claude API. Google Cloud and Amazon Bedrock scope the cache to the organization instead, and separate organizations never share entries anywhere.